**Do I need a token service just to clone?**

*I'm new to Claude Code self-hosted environments. Our runner machines already clone from our git server over SSH. Does my `checkout` hook really have to mint a credential for every session?*

No. A per-session clone credential, issued from the session's verified identity, is one of two ways to authenticate git in the `checkout` lifecycle hook (the script that stands in for the runner's own clone and fetch). The other is to fall back to the git authentication the runner host already has. That can be an SSH agent, a credential helper, or a `.netrc` file, so your existing SSH setup qualifies. Self-hosted environments are in public beta, available on Team and Enterprise plans.